Each cover letter from a Claude-powered job application helper is scored by a second model against a rubric. The developer tracks that grading spend in a separate notebook, because the eval report's dollar figure seems to cover only the drafting.

The `/claude-api build-eval` layout can include grading costs once the runner records them. On each row of `results.jsonl`, the file with one JSON object per case, a model-graded eval adds `judge_model` for the model that did the scoring and `judge_usage` for its token usage. These sit alongside the app's own `model` and `usage`.

`cost_usd` is derived as `model` × `usage` plus, when the judge fields are present, `judge_model` × `judge_usage`. Omitting them can leave up to half of the real cost invisible. The runner only stores these fields and does not compute the cost itself.